A user reviewing a suggested CLAUDE.md edit sees three things for every addition: the file it targets, a one-line reason, and the brief new line itself, marked with `+` inside a `diff` block.

````
### Update: ./CLAUDE.md

**Why:** [one-line reason]

```diff
+ [the addition - keep it brief]
```
````

Claude is told to follow this template in the Show Proposed Changes step of `/revise-claude-md`, the command from Anthropic's claude-md-management plugin that captures learnings from a Claude Code session.